Credential resolution in `ant`, the Anthropic CLI, stops at the first match in this list:

1. `ANTHROPIC_API_KEY` or `--api-key-stdin`
2. `ANTHROPIC_AUTH_TOKEN` or `--auth-token-stdin`
3. the profile named by `--profile` or `ANTHROPIC_PROFILE`
4. Workload Identity Federation env vars
5. Claude Models on Google Cloud (Anthropic managed) settings
6. Claude Platform on AWS settings
7. Microsoft Foundry settings
8. Amazon Bedrock settings
9. the active or default profile on disk

One exception applies from `ant` 2.17.0: the `--profile` flag overrides the API key and auth token environment variables.